`/new-sdk-app` is a slash command in the agent-sdk-dev plugin, titled the Agent SDK Development Plugin, which is kept in Anthropic's claude-plugins-official GitHub repository. Its job is to create and set up a new Claude Agent SDK application in either TypeScript or Python. The command's argument hint is `[project-name]`, and the name is optional, so both of these forms are valid:

```bash
/new-sdk-app my-project-name
```

```bash
/new-sdk-app
```